Neither the clear-and-convincing burden for invalidating a patent nor the preponderance standard at trial is satisfied by a chart that Claude produces with Anthropic's claude-for-legal repository. What comes out is a prima facie draft, and an attorney has to review it. That disclaimer is part of the `/claim-chart` skill in the `litigation-legal` plugin, which builds patent claim charts and civil element charts.